Caution is due with a Claude artifact made by someone else: give it the same treatment as a file from a sender you don't know, and open it only if you trust the person who shared it. What you type into it may not stay with you, because some artifacts save entries where all viewers can see them, as a shared tracker does with its items. Before entering sensitive information, find out whether the artifact uses that capability, which is called shared storage.